**Does the SDK thread helper recover from a lost thread?**

*If I use the SDK thread helper for Claude message threads, do I still need my own `thread_not_found` handling, or is it all automatic?*

Much of it is automatic. In the message threads beta (`message-threads-2026-08-12`), when a continue request returns the `thread_not_found` 404, the SDK thread helper sends one replay on its own: a new create request holding the full conversation. It also omits the `cache_control` breakpoints of earlier turns.

One gap remains. The automatic replay can contain a response that stopped with `schema_enforcement_failed`, which signals output that didn't match your schema and should be left out. Handle that stop yourself: if the helper's params end with that `assistant` message, remove it from `messages` before you create the new thread.